**Advisor tool and memory tool in the Anthropic C# SDK**

The advisor tool was added to the Anthropic C# SDK in version 12.14.0, released on 2026-04-09, and it was a beta feature in that release. The memory tool followed in version 12.18.0 on 2026-05-05, also as a beta. The two tools arrived separately, so version 12.14.0 included the advisor tool but came before the memory tool.